**Support reply: "Did Google Cloud remove image support for my Claude model?"**

*Ticket.* A developer writes that a service passes image URLs to the Messages API on the Claude API, and asks whether moving to Claude Models on Google Cloud (Google managed) means picking another model or switching vision on.

*Reply.*

Neither change is needed. All Claude models accept images, vision is always on in the Messages API and in Claude Managed Agents, and the Google managed offering keeps every model available for vision. What changes is how the image is delivered.

An `image` content block can use one of three source types: base64 data embedded in the request, a URL to a hosted image, or a `file_id` from the Files API. Claude Models on Google Cloud (Google managed) accepts the first type only. URL and `file_id` sources are unavailable there, as they are on Amazon Bedrock and Amazon Bedrock (bedrock-runtime). Your service would have to fetch each image itself and send it base64-encoded. It must also fit every request within a size limit that is lower than the Claude API's.

Before rewriting anything, confirm which Google Cloud offering you plan to use, since there are two:

- **Claude Models on Google Cloud (Anthropic managed)** has the same vision availability as the Claude API: the Messages API and Managed Agents, all models, and no platform-specific restriction listed.
- **Claude Models on Google Cloud (Google managed)** lists the Messages API alone, base64 only, with the lower request size limit.

On the Anthropic managed offering, an organization admin can turn off **Allow images and PDFs by URL** in the Claude Console. The setting is on by default, and URL images depend on it staying on.